**Forum Thread: "Must my Rust service assemble Agent Platform URLs?"**

**Question.** I tested Claude Models on Google Cloud (Google managed) with cURL and had to rearrange my Messages API request to fit it. Now I'm writing the real service in Rust. Do I have to repeat that rearranging in code?

**Accepted answer.** Not if you use the Anthropic Rust SDK. What you ran into were the two main ways in which this offering's requests differ from the Messages API. First, the Agent Platform endpoint URL says which model you want, so a cURL body omits `model`. Second, `anthropic_version` travels inside the body, not as a header. Beyond that, the requests are nearly identical.

The SDK absorbs both differences. You keep supplying a `model` value, and the SDK transfers it to the endpoint URL. It also sets `anthropic_version` for you, to the API version that it uses with the Claude API.

The Rust client for this offering is `vertex::Client`. To get it, turn on the `vertex` feature when adding the `anthropic` crate, and add `tokio` with two features:

```bash
cargo add anthropic --features vertex
cargo add tokio --features macros,rt-multi-thread
```

**Follow-up.** My cURL test URL ended in `:rawPredict`, but a colleague's ends differently. Is one of us wrong?

**Reply.** Probably neither of you. Agent Platform has two endings for these requests. A URL that finishes with `:rawPredict` is for a non-streaming call, and one that finishes with `:streamRawPredict` is for a streaming call. If your colleague is streaming the response, the second ending is the right one for them. Keep this in mind if you hold on to your cURL scripts for debugging next to the Rust service.